**Inputs of the Disable API Key endpoint**

The Claude API's Disable API Key endpoint, which turns a key off until it is enabled again, has a single path parameter called `api_key_id`. It is a string holding the ID of the API key to disable, and it fills the placeholder in `POST /v1/organizations/api_keys/{api_key_id}/disable`. The endpoint also accepts an `anthropic-version` header, a string that is optional.